Because consensus estimates shift over time, any figure quoted ahead of an earnings report should always carry a record of where it came from and on what date. Published consensus is also not the only benchmark: "whisper numbers" taken from buy-side surveys are described as often the more relevant one. Claude receives both pieces of advice from the earnings-preview skill, which Anthropic publishes in the earnings-reviewer agent plugin of its anthropics/financial-services GitHub repository.